**Q: I assumed that archiving a dream and cancelling a dream were the same operation. Does the Anthropic TypeScript SDK have one method for both?**

No, the beta Dreams resource gives each action its own method and endpoint. To archive a dream, call `client.beta.dreams.archive(dreamID, { ...params })`, which sends POST /v1/dreams/{dream_id}/archive. To cancel one, call `client.beta.dreams.cancel(dreamID, { ...params })`, which sends POST /v1/dreams/{dream_id}/cancel.

```ts
const archived = await client.beta.dreams.archive(dreamID, { ...params });
const cancelled = await client.beta.dreams.cancel(dreamID, { ...params });
```

The signatures match: the dream's ID comes first, the HTTP method is POST, and the result is a `BetaDream` in each case.